Someone building on a cloud platform that offers Skills can rely on the Claude API details for them, apart from exceptions in how Skills are shared and in what that particular platform makes available. The feature's reach extends beyond the API too, since Claude Code, claude.ai and Claude Managed Agents all support it. The feature spanning these products is Agent Skills: reusable, filesystem-based resources that give Claude domain-specific expertise.